**Setting `forceLoginOrgUUID` on macOS and in the configuration template**

`forceLoginOrgUUID` limits standard Claude Desktop sign-in to the Claude organization whose ID it holds, and it must be placed in a location that the app reads. On macOS, when the Mac has a machine profile for Claude Desktop, add the key to that profile. Administrators who work from the Claude Desktop configuration template set the key through the template's **Required organization** setting.